You need a version's ID before you can download the CSV that tells you which customers are on Anthropic's zero data retention (ZDR) eligibility list, so retrieval on the Claude API has two steps: look up the latest version, then fetch its file. For the lookup, ask for one result under the `efs_edc_20261119` policy. Results carry `type` `eligibility_list`, `id`, `policy`, `created_at`, and a `file` object with `size_bytes` and `sha256`. Both steps need the `platform-efs-attestation-2026-11-05` beta, added automatically by the SDK and CLI. In Python, the lookup method is `eligibility_lists.list`:

```python
client = anthropic.Anthropic()

page = client.beta.user_profiles.eligibility_lists.list(
    policy="efs_edc_20261119",
    limit=1,
)

for version in page.data:
    print(version.id, version.file.size_bytes, version.file.sha256)
```